**Carrying the active span into hand-built Claude API requests (C#)**

Some C# code builds its own HTTP requests to the Claude API, or relies on a client other than the Anthropic SDK. For API spans to connect to that code's OpenTelemetry traces, the request headers must carry the trace context of the active span, read from `Activity.Current`.

```csharp
new TraceContextPropagator().Inject(
    new PropagationContext(Activity.Current?.Context ?? default, Baggage.Current),
    request,
    (carrier, key, value) => carrier.Headers.Add(key, value));
```

The lambda adds each key and value as a header. The call performing the injection is `TraceContextPropagator.Inject`, and both it and `PropagationContext` come from `OpenTelemetry.Context.Propagation`.